**Replace IP Allowlist (Claude API, beta)**

Replace IP Allowlist is the Claude API endpoint `POST /v1/organizations/ip_allowlist`. It swaps an organization's IP allowlist, the set of address ranges the organization permits, for the list sent in the request, and it does so in one atomic write. Ranges missing from the request are removed, so the body has to carry the complete list rather than only the additions. The call leaves enforcement as it was, neither turning it on nor turning it off. The endpoint belongs to the IP Allowlist API, which is in beta for Claude Enterprise and Claude Console organizations.